# Review: a teammate's setup notes for the Claude Code Desktop simulator pane

The notes under review cover the iOS Simulator pane, which Claude Code Desktop offers in public beta on macOS for Pro, Max, Ultra, Team, and Enterprise plans. It isn't available in Enterprise organizations with a HIPAA configuration enabled or with a third-party provider.

> 1. Create every simulator we need with **Add simulator…** in the pane's device list.
> 2. Prompt Claude with "run the app."
> 3. If Claude offers to export Xcode agent skills, remember they only affect this repository.

**Line 1 is right for one device family.** **Add simulator…**, at the end of the device list, is how to get an iPhone Duo when the list lacks one: select it and pick an iPhone Duo device type. It makes only iOS simulators, though. For our Apple TV and Apple Vision Pro targets, create them in Device Hub on Xcode 27, or under **Window > Devices and Simulators** on Xcode 26 and earlier.

**Line 2 should name the device.** Suggested prompts:

```text
Run the app on the iPhone Duo simulator and check the settings screen closed, half open, and open.
```

```text
Build the app, run it on the Apple TV simulator, and check the settings screen.
```

Switching the pane by hand also works, and its controls can detach an Apple TV or Apple Vision Pro simulator and save screenshots and recordings of it.

**Line 3 is wrong.** Claude may ask about the export before an iPhone Duo layout check. The skills, which come with Xcode to guide coding agents and include one for iPhone Duo layout readiness, go to your personal skills folder, so Claude Code loads them in your other projects too.